A drone-survey company built a worker to fetch messages that Anthropic flags, reusing the base image of its report service. The federation settings look right, yet the worker seems to authenticate with some other credential. The base image sets `ANTHROPIC_API_KEY`.

On Claude Platform, reading a flagged message through the beta Safety Cases API uses an access token scoped `flagged_messages:read`. Those messages are listed in a Safety Case, the record Anthropic sends for an organization to investigate. The CLI and the SDK pick up the token from a CLI sign-in or from Workload Identity Federation settings, but certain environment variables override it.

The fix is to unset `ANTHROPIC_API_KEY`, `ANTHROPIC_AUTH_TOKEN`, and any other variable that overrides the token before the read runs:

```bash
unset ANTHROPIC_API_KEY ANTHROPIC_AUTH_TOKEN
```

The same step applies on a personal computer after `ant auth login --profile flagged-messages --scope flagged_messages:read`.